Open-ended survey answers get summarized by three jobs at a market research firm, and one of them runs on Google Cloud. A developer wants a search-and-replace list that catches every old Haiku model name in the configuration files.

For a move from Claude Haiku 3.5 or Claude Haiku 3 to Claude Haiku 5.5, the strings are:

| Old ID | New ID |
|---|---|
| `claude-3-5-haiku-20241022` | `claude-haiku-5-5` |
| `claude-3-5-haiku-latest` (its alias) | `claude-haiku-5-5` |
| `claude-3-haiku-20240307` | `claude-haiku-5-5` |
| `claude-3-5-haiku@20241022` on Claude Models on Google Cloud (Google managed) | `claude-haiku-5-5` |

The Google Cloud ID has `@` before the date, so a search for the hyphenated form misses it. This table doesn't cover Amazon Bedrock, where code uses the Claude Haiku 5.5 ID for that platform. After the swap, the Messages API requests still need the other migration changes, such as ending `messages` with a user turn.